**Q: On my Mac, a non-Apple ssh is first on my PATH, but Claude Desktop connected to a machine on my local network using the system ssh and its settings. Is that a bug?**

A: That behavior is intended. macOS can deny local network access to an `ssh` that isn't Apple's. When it denies the first `ssh` on the `PATH` and `sshClientPath` (the setting that pins one `ssh` program) is unset, Claude Desktop 2.9939.2 or later connects with `/usr/bin/ssh` instead. The connection then uses that program's authentication and `ssh_config` support, not those of your own build. Wrapper scripts are affected too: if the first `ssh` on the `PATH` is a script, the script doesn't run for that connection.